A podcast host's show-notes generator runs on self-managed Kubernetes. Its developer drafted a cron job to write a fresh credential file into the pod every few minutes so it could authenticate to the Claude API.

Kubernetes handles that job itself when the pod uses Workload Identity Federation (WIF) on Claude Platform. A `projected` volume with a `serviceAccountToken` source writes a fresh JSON Web Token to the mount path and rotates it before `expirationSeconds` elapses. These parts go in the pod spec:

```yaml
spec:
  serviceAccountName: inference-worker
  volumes:
    - name: anthropic-token
      projected:
        sources:
          - serviceAccountToken:
              audience: https://api.anthropic.com
              expirationSeconds: 600
              path: token
  containers:
    - name: app
      image: your-registry/inference-worker:latest
      volumeMounts:
        - name: anthropic-token
          mountPath: /var/run/secrets/anthropic.com
          readOnly: true
```

The token lands at `/var/run/secrets/anthropic.com/token`, mounted read-only. Its audience and lifetime should be the ones expected by the federation rule, the Anthropic resource that matches incoming tokens.